**Q: What can the Opus Growth connector do to a site on AI Server, and what stops it from changing things by accident?**

For websites on AI Server, which is Opus Growth's own hosting, the plugin's Claude marketplace listing gives these abilities. The connector can create a site, deploy and edit the site's files, manage DNS verification and mail records, set 301 redirects (permanent redirects from one address to another), and back up or restore the site's database. The safeguard is a two-step process. Every change first returns a preview, and it is applied only with `confirm=true`, after the user has approved it.